**If I want a dashboard in Major, I assume I have to export my numbers and lay out the thing myself. Is that how it goes?**

No, not by Major's own account. The Claude Marketplace listing for Major, an enterprise app-building platform powered by Claude, says that you describe a dashboard and Major builds it. The data is live and is pulled from your company's databases and SaaS (software-as-a-service) tools, so the dashboard draws on those systems directly. The result is one shareable view, which the listing presents under the heading "See your business in one place".